**Moving very large row counts in and out of Salesforce**

Tens of thousands to millions of rows call for an asynchronous workflow in Salesforce rather than a single request with an immediate answer. The caller first creates a job, next uploads data or waits, then polls the job's status, and finally downloads the results. The same four steps cover both loading and exporting. The interface that works this way is Bulk API 2.0, as documented by the Salesforce plugin in Anthropic's claude-tag-plugins repository.